**`/code-review` in Claude Code 2.1.246**

`/code-review` is a Claude Code command that Claude can start on its own. Version 2.1.246 extended that ability to more setups. Claude can also start it on Bedrock, Vertex AI and Foundry, through the Claude apps gateway, and when telemetry or non-essential traffic is disabled.